Before deep debugging of a Zoom Meeting SDK integration built in React Native, a developer can run a short set of preflight checks. The partner-built Zoom plugin for Claude supplies them in a document titled "Meeting SDK React Native 5-Minute Preflight Runbook". Its full path in the anthropics/knowledge-work-plugins repository on GitHub is `partner-built/zoom-plugin/skills/meeting-sdk/react-native/RUNBOOK.md`.